**Comparison: four sources of test inputs for a Claude app eval**

Whether or not test cases already exist, an eval for a Claude-powered application needs realistic inputs. Four sources are ranked below. Read from the top and take the first that is available and that the app's owner is comfortable using.

| Rank | Source | What it offers | What to watch |
|---|---|---|---|
| 1 | Production transcripts or logs | The highest fidelity | Must be usable in practice, which is checked before pulling a sample |
| 2 | Bug reports, support tickets, "this went wrong" examples | Often the most valuable cases, since someone complained about them | Someone has to identify the channel or tracker where they gather |
| 3 | Examples the developer writes by hand | Five to ten cases off the top of the head | Usually tilted toward the salient over the frequent |
| 4 | Inputs synthesized from the codebase | Candidates that exercise the flow | The lowest fidelity, and not to be done cold |

For rank 1, find out where the logs live, which may be Datadog, a database, S3 or a logging endpoint. Two questions precede any pull: will a retention policy force deletion of the data, and does the data contain PII (personally identifiable information) that cannot sit in a repo?

Rank 3 examples are a seed. Their skew makes them unsuitable as the entire set.

Rank 4 means reading the system prompt, tool descriptions, docs and tests, and generating inputs from them. It depends on rank 3: gather three to five real examples and one sentence on what makes a case hard in the domain, then generate variations of those examples. The owner should be told plainly that this is the lowest-fidelity option.